**Q: If an MCP extension's stage is just a folder name, what stops a maintainer with write access from dropping a spec into `specification/stable/` and claiming it's Stable?**

An approval rule does. SEP-3392 (Extension Lifecycle, created 2026-09-25) recognizes that moving a directory needs only write access, so it adds a check for Model Context Protocol extensions: a specification can enter `specification/beta/` or `specification/stable/` solely by way of a pull request that a Core Maintainer approves. Beta and Stable are each granted by an Extensions Track SEP, and the pull request requirement ensures that an extension cannot display a stage that no SEP has given it. The SEP lists this among its security controls.